The lead of one Model Context Protocol (MCP) working group keeps a private list of newcomers who want to help, and messages someone with higher permissions each time one of them needs to be added. The MCP Infrastructure Working Group, which builds the project's shared automation, lists this problem first among its initial deliverables: letting authorized leads of MCP working groups invite contributors to the organization and manage access for their own groups. Its scope includes contributors who cannot yet open pull requests. Two limits apply. The ability is meant for authorized leads, and it covers their own groups only. Deciding who holds a role stays with project governance. The charter lists this as work to deliver, and access is managed in the `modelcontextprotocol/access` repository on GitHub.